**Audit procedure: can this deployment accept images?**

A team that wants to add screenshot input to an existing Claude text feature can confirm support in three checks. Vision, Claude's image-input capability, is a stable feature.

**Check 1: the model ID.** A service still pinned to a 4.x model qualifies if it uses claude-haiku-4-5-20251001, claude-sonnet-4-6, claude-opus-4-5-20251101, claude-opus-4-6, claude-opus-4-7 or claude-opus-4-8. A service on the 5 generation qualifies with claude-haiku-5-5; claude-sonnet-5, claude-sonnet-5-5 or claude-sonnet-5-6; claude-opus-5, claude-opus-5-5 or claude-opus-5-6; claude-mythos-5, claude-mythos-5-1 or claude-mythos-5-2; or claude-fable-5, claude-fable-5-1 or claude-fable-5-2. The ID claude-mythos-preview also passes.

**Check 2: the exact platform name.** "We run on AWS" is too vague to record. Claude Platform on AWS is stable for vision and has no platform-specific note. Amazon Bedrock and Amazon Bedrock (bedrock-runtime) are stable too, but they take images only as base64 sources (encoded data placed in the request body), cap each image at 5 MB in base64-encoded form, and allow a lower total request size.

**Check 3: a hands-on trial.** A sample screenshot can be tried before any code is written. claude.ai accepts an image uploaded like a file or dragged and dropped straight into the chat window. The Playground in the Claude Console lets an image be added to any **User** message block. The third way in, and the one that the service itself will use, is an API request carrying an `image` content block.